**Q: Quick check on `BetaComplianceReviewOrder` in the Claude platform's beta Compliance API: `"asc"` gives the oldest first, right?**

Yes. `BetaComplianceReviewOrder` is the sort direction type for the Review part of the beta Compliance API, and it has exactly two values:

```
BetaComplianceReviewOrder = "asc" or "desc"
```

With `"asc"`, the oldest comes first. With `"desc"`, the order flips and the newest comes first. Newest first is also the default ordering of the two Review list endpoints, List Review Cases (`GET /v1/compliance/review/cases`) and List Review Notices (`GET /v1/compliance/review/notices`), so `"asc"` names the opposite of that default.